**Looking up one machine account without scanning them all**

An internal dashboard at a pet-insurance comparison site shows details for a single automation identity. Its author fetches the full list of accounts from Claude Platform and filters for the ID in his own code, and now he wants an edit button too.

The identity is a Workload Identity Federation (WIF) service account, the non-human identity (`svac_...`) that federated tokens act as. The Admin API addresses each one by ID:

```
GET  https://api.anthropic.com/v1/organizations/service_accounts/{service_account_id}
POST https://api.anthropic.com/v1/organizations/service_accounts/{service_account_id}
```

`GET` reads the account, which replaces his filter, and `POST` to the same path updates it. Both requests need the API version header and an OAuth access token with the `org:admin` scope in `authorization: Bearer`. An Admin API key in `x-api-key` is not accepted on this endpoint.